Claude Code was used at Bubble to move the frontend from jQuery to SolidJS and to implement new designs for two parts of the Bubble editor: the Notes panel and the style variables subtab. These items had been sitting on the no-code company's backlog because the migration work wasn't justified. Using Claude Code lowered the bar enough that the team shipped them.